**Same data, fewer tokens?**

*I'm confused. If my tools return identical payloads either way, how can calling them from code be cheaper in tokens?*

The payloads go to a different place. In programmatic tool calling on the Claude API, a script in the code execution container (`code_execution_20260120` or later) calls your tools, and three things follow:

1. The tool results stay out of Claude's context. Only the script's final output is added.
2. Filtering, aggregation and other intermediate transformations happen in code, which consumes no model tokens.
3. Several tool calls share one code execution, which has less overhead than separate model turns.

As a rough scale, calling 10 tools directly takes about 10 times the tokens of calling them programmatically and returning a summary.